**Worked Example: An Oversized Option and the Comparison Table**

Consider a trade study run with the trade-study-report skill from the Claude for Manufacturing plugin. One hard requirement is a 400mm envelope, and Option D measures 412mm.

**Sorting the option.** Exceeding the envelope violates a hard requirement, just as missing a mandatory certification or failing a pass/fail load case would. The skill treats such an option as disqualified, so the overage is not turned into a scoring penalty.

**Placing it on the right list.** Option D goes into the constraint compliance summary, the list of disqualified options and the requirement each one broke. It stays out of the ranked comparison, which is reserved for options that satisfy all hard requirements. The skill's decision-memo reference gives this wording:

> "Option D is excluded from the ranking: it exceeds the 400mm envelope constraint at 412mm. This is disqualifying, not a scoring penalty — see the constraint compliance summary."

**Building the table for the options that remain.** Each option takes a row and each criterion takes a column. A cell holds the raw score and the normalized score, and for the winning combination of weights it also holds the contribution to the total. Every option's weighted total is shown and ranked, and the source of every score is cited according to the skill's `matrix-and-scoring.md` reference.

**Writing the header.** The header counts the scores by their basis, meaning how many came from analysis, how many from estimate and how many from judgment. The skill's example reads:

> "14 analysis, 5 estimate, 6 judgment."